**Our tax-prep app is busy for a season and nearly silent afterward. When we come back, does the Claude API let us resume at last season's volume?**

Don't plan on it. A ramp limit caps how fast your organization's token usage on a model can grow, and it is based on your highest per-minute usage of that model in the recent past. After a period of lower usage, it comes back down. There is a floor, though: the limit never falls below a starting amount, even for a model you haven't used recently. That starting amount varies by model and can change, so avoid building a fixed figure into your relaunch plan. Begin at a low rate and raise traffic gradually.